**Editing workshop: revising a first-draft rubric line by line**

Every outcome in Claude Managed Agents (beta) needs a rubric, and an outcome cannot be defined without one. An outcome is the end result that the agent iterates toward, and the rubric is the markdown document that describes how each criterion is scored. Suppose an analyst drafts this for a discounted cash flow (DCF) model:

```markdown
- The costs make sense
- The terminal value is fine
- The file is tidy
```

The grader, which evaluates the agent's artifact, scores each criterion independently. A line such as "The file is tidy" offers nothing definite to check, just as "The data looks good" offers nothing, and vague lines of this kind produce noisy evaluations. The model to imitate is "The CSV contains a price column with numeric values," which is explicit and gradeable. The three lines become:

```markdown
## Cost Structure
- COGS and operating expenses are modeled separately

## Terminal Value
- Terminal growth rate does not exceed long-term GDP growth

## Output Quality
- All figures are in a single .xlsx file with clearly labeled sheets
```

The first two revised criteria test the financial content, and the third tests the shape of the deliverable. Both kinds belong in the same rubric. A fuller DCF rubric adds the headings Revenue Projections and Discount Rate, for five groups of bulleted criteria in total.

If the analyst cannot think of sharper wording, an existing model that is known to be good can supply it. Give that file to Claude, ask for an analysis of what makes it good, and turn the analysis into criteria. This route often gives better results than drafting with no example at hand.